**`discovery` JWKS mode**

`discovery` is the default `jwks.type` for a Workload Identity Federation issuer on Claude Platform:

```json
{ "type": "discovery", "discovery_base": "https://..." }
```

Anthropic fetches `<discovery_base or issuer_url>/.well-known/openid-configuration`, reads `jwks_uri` from that document, and retrieves the JWKS (the issuer's public signing keys) from there. `discovery_base` is optional and is set when the discovery URL differs from `issuer_url`. The mode fits identity providers that serve a standard OIDC discovery document publicly. Most managed providers support this, including EKS, GKE, Cloud Run, GitHub Actions and Entra ID.